A founder planning an AI feature for programmers asks what went wrong for teams who tried something similar early on. Graphite's history, as told in Anthropic's customer case study, is one example. In early 2023, after repeated requests from development teams, Graphite explored AI-powered code review, and the first experiments were disappointing. Co-founder Tomas Reimers said, “The models would hallucinate and confidently claim problems in pull requests that didn’t exist.” Hallucinating here means producing false statements as though they were true. Reimers added, “When the bot generated incorrect but specific statements, people were frustrated.” Graphite concluded it needed something that matched human-level understanding of code while staying highly accurate, and later built its reviewer on Claude.